An overnight agent that repairs failing builds uses server-side context management on the Claude API. A new engineer reasons that if the API shortens what Claude sees, replayed reasoning must stop verifying, and proposes turning the feature off.

The proposal misreads preserved thinking. Its prefix check, which tests whether the conversation before a `thinking` block is unchanged, runs on the request as the client sent it. Whatever the API itself adds or rewrites server-side is outside the comparison: server-side compaction, context editing, thinking clearing and the API's own injected text.

The feature can stay on, and any investigation of dropped thinking should focus on what the agent's own code changes between requests. One server-side effect does count: a beta that makes the API inject a tool (code execution, the web-search fallback) changes the compared tool set.